Professor Alvarez starts using a deadline tracker at his Texas clinic and is told at first setup that it cannot check his students' dates. He asks whether it could just borrow another state's ranges.

The `deadlines` skill in the legal-clinic plugin of Anthropic's claude-for-legal repository forbids that. When no plausibility band file (a table of typical deadline ranges) exists for the clinic's jurisdiction, the skill makes a hard stop at cold-start and tells the supervisor it can still add, report, update, complete and close deadlines but cannot sanity-check them. It must not fall back to the California table for a non-California clinic; that silent degradation is the failure the rule exists to prevent. If Alvarez acknowledges the gap and proceeds, every entry carries this marker, and his review should treat the dates as unchecked:

```
warnings: no-plausibility-band
```